**I know version history survives when a single memory is deleted. Presumably it survives deleting the whole store too?**

No. Versions in Claude Managed Agents memory (beta) belong to the store. That ownership explains why removing one memory leaves its versions in place, and it also means the versions go when the store goes. `DELETE /v1/memory_stores/{memory_store_id}` permanently removes the store, every memory in it and every version. The same operation is `client.beta.memory_stores.delete()` in Python and `client.beta.memoryStores.delete()` in TypeScript.

If the history matters, export the versions through the API before you delete. Archiving is the other way to retire a store: it makes the store read-only and blocks attachment to new sessions, and it is one-way as well.